**Tracking instruction files and settings mid-session**

Instruction files do not all enter Claude's context at launch; some are loaded lazily as a Claude Code session goes on. To run a hook whenever a CLAUDE.md or a file matching `.claude/rules/*.md` is loaded, at either time, register it under `InstructionsLoaded`. Noticing that a configuration file was modified while the session is running is the job of another event, `ConfigChange`, although some changes skip that hook.